**Tracking legal work after an acquisition closes**

Once a deal has closed, in-house counsel may ask "what's left on the deal", want the "integration status", or need to see "consents outstanding". Requests worded that way, along with "post-closing" and "contract assignment", call for a post-closing M&A integration tracker that keeps a workplan in phases, follows consents, handles contract assignment at scale and produces status reports each week. Anthropic's anthropics/claude-for-legal repository on GitHub supplies one inside its corporate-legal (Corporate Counsel) plugin, as the skill named `integration-management`.